Fatima is porting her company's Model Context Protocol (MCP) client library. The old code opens every connection with a greeting exchange that agrees on a version and learns what the server offers, and she can't find where that step belongs in the stateless design.

It belongs nowhere. SEP-2575 ("Make MCP Stateless", Final, created 2025-06-18) removes the `initialize` / `notifications/initialized` handshake and reassigns its two jobs:

- **Version negotiation** happens per request, through `MCP-Protocol-Version` headers and `_meta` fields such as `io.modelcontextprotocol/protocolVersion`.
- **Capability discovery** is handled by the `server/discover` RPC.

For the new protocol version, Fatima drops the opening exchange, attaches version information to each request, and calls `server/discover` to learn the server's capabilities. The change is backward-incompatible and requires a new protocol version. SEP-2575 is kept as a historical record, with the current MCP specification as the authoritative reference.